**Uniquely identifying a skill in the Anthropic Terraform provider**

Telling one skill from another calls for a unique value, and the human-readable `display_name` is not unique. In the public-beta Anthropic Terraform provider, the unique identifier is the `id` string found on every entry in the `items` of the `anthropic_skills` data source. Neither the length nor the format of these IDs is fixed, as both may change over time. The attribute is read-only.

```hcl
data "anthropic_skills" "published" {
  source = "anthropic"
}

output "published_ids" {
  value = data.anthropic_skills.published.items[*].id
}
```